Organization resources such as `anthropic_workspace` need organization-level access, which an admin obtains at a terminal with `ant auth login --profile admin --scope org:admin`. When the same configuration also holds Managed Agents resources, connect that Claude API login through a second `provider "anthropic"` block. Give it `alias = "admin"`, `organization_id = var.organization_id` and `profile = "admin"`. Leave out `workspace_id`, which this aliased organization-level block can't set.